To keep your own text about the current session on screen in Claude Code, write a command that reads JSON from standard input and writes text to standard output. The incoming JSON is session data that Claude Code supplies, and the printed text is what gets shown. That exchange is how the status line works, and the `statusLine` setting names the command, as in this inline example built on the `jq` JSON parser:

```json
{
  "statusLine": {
    "type": "command",
    "command": "jq -r '\"[\\(.model.display_name)] \\(.context_window.used_percentage // 0)% context\"'"
  }
}
```